**`--teammate-mode` in the Claude Code CLI**

`--teammate-mode` controls how the teammates in a Claude Code agent team are displayed. Four values are accepted: `in-process`, `auto`, `tmux`, and `iterm2`. The default is `in-process`.

```bash
claude --teammate-mode auto
```

A setting named `teammateMode` covers the same choice, and the flag overrides that setting for the current session.